If a tool result in an agent's session contains a credential, that credential goes to your inference provider when the session is reviewed for risky behavior. The cause is how risk detection operates in self-hosted Claude Managed Agents: each check passes along the content of the sessions it reviews, tool results included.